Ingrid administers Claude for a wine importer on an Enterprise plan. Staff want Claude's shell commands in Cowork to pull price files from one supplier's site. She wants to permit that domain without opening package registries or GitHub.

The **None** option does this, despite its name. In **Organization settings > Capabilities**, with **Allow network egress** on, she sets **Domain allowlist** to **None** and enters the supplier's domain under **Additional allowed domains**. Shell commands can then reach `anthropic.com` and `claude.com` hosts plus the domains she listed. Team plans work the same way.

Someone on an individual plan gets the same result in **Settings > Capabilities** by setting **Which sites to allow** to **None** and listing domains under **Add a website**; the Free plan doesn't show **Allowed websites**, where that choice is made. These settings govern shell commands, and generally not connectors, desktop extensions or local MCP servers.